A design systems lead named Sven is tired of exporting screenshots for review. He would also like a critique to reflect what customers have complained about lately.

The design-critique skill, in the Design plugin of Anthropic's anthropics/knowledge-work-plugins repository, has extra instructions for when connectors, the links to outside tools, are available. If a design tool (written `~~design tool` in the skill) is connected, Claude is told to pull the design directly from Figma, inspect components, tokens and layers, and compare against the existing design system for consistency. If a user feedback tool (`~~user feedback`) is connected, Claude is told to cross-reference design decisions with recent user feedback and support tickets.

Each behavior depends on its own connection, so Sven needs both to get both. The skill points to the file CONNECTORS.md for checking which tools are connected and for unfamiliar placeholders.